**We haven't picked a language for our Claude API project. Does every SDK come with runnable samples?**

*I'd like the team to run something real in each candidate language before we commit.*

Yes. All eight Anthropic SDK repositories include an `examples/` directory of programs you can run: Python, TypeScript, Java, Go, Ruby, C#, PHP and Rust. They live on GitHub under the `anthropics` organization, for instance `https://github.com/anthropics/anthropic-sdk-ruby` and `https://github.com/anthropics/anthropic-sdk-rust`. One difference matters if your comparison involves refusal handling. The refusal-fallback / `fallbacks` examples appear in seven of the repositories, and the Rust repository is the one without them.